An organization with three Amplitude projects that wants Claude Tag to query all three by API key has to set up three key pairs and three credentials, since Amplitude ties every key to one project. Each pair travels as a username and password over HTTP Basic authentication: the project's API key is the username, and the secret key is the password. This is how the **Paste an API key** route of the Amplitude connector authenticates.